A marketing manager sends Omar, the administrator, a screenshot of Claude's Slack post: "I hit an authentication error and couldn't finish this turn." Omar's first instinct is to replace the credential for the analytics service he connected last month.

That would target the wrong thing. In Claude Tag, this notice doesn't point at a connected service. It means Claude's own request failed an authentication check partway through the turn, usually for a temporary reason such as a GitHub rate limit. Two other problems look different:

- When a connected service's credential fails, Claude reports it as a tool error inside its reply.
- When a direct message (DM) sender's seat doesn't qualify for DMs, the reply is "Your Claude account is connected, but it doesn't have access in this organization."

Omar asks the manager to mention Claude in the same thread after a few minutes.